When a developer needs to change an existing memory store through Claude's beta Memory Stores API, the request is a POST carrying the store's ID in the URL, which is the Update a Memory Store operation: `POST /v1/memory_stores/{memory_store_id}`. Reading a single store is done by the Retrieve a Memory Store operation, `GET /v1/memory_stores/{memory_store_id}`.